**Why an allowed action is still blocked in Claude Code**

If Claude Code blocks an action that one of your settings files allows, look for a conflicting rule in another scope. A project's settings may deny what your user settings permit, or your user settings may deny what the project permits. Either way the action is blocked. The cause is evaluation order: Claude Code checks deny rules from all scopes ahead of any allow rule.